Race results from a trail running series usually list a finishing time in minutes, but some rows say "did not finish" or "disqualified". The Ruby importer that has Claude read these sheets stores everything as text and then guesses which entries are numeric.

One field can be allowed two types instead. In a structured outputs model, meaning an `Anthropic::BaseModel` subclass that defines the JSON schema for Claude's reply, the Claude Ruby SDK offers `Anthropic::UnionOf[T1, T2]` for union types:

```ruby
class Finisher < Anthropic::BaseModel
  required :name, String
  required :result, Anthropic::UnionOf[Float, String]
end
```

The SDK maps the union to `anyOf` in the JSON schema, so `result` may match either alternative: a number for a completed race or a string for a status note. The importer supplies the class through `output_config: { format: Finisher }` when calling `client.messages.create`.